**Orders stopped going through after a "harmless" addition**

For weeks, Claude submitted restock requests to a brewery distributor's ordering host, because the channel's environment (the sandbox that Claude works in) already allowed it. Then a developer made the permission explicit, and the submissions began to be refused.

What she added was an allow domain entry in a Claude Tag Bundle. For a host that the environment already allows, such an entry can reduce access, for example by refusing `POST` requests or breaking client certificates. By default it covers only `GET`, `HEAD`, and `OPTIONS` on port 443. To keep a method or port working, list it in the match fields, as this Python SDK call does:

```python
client = anthropic.Anthropic()

domain = client.beta.organization.claude_tag.bundles.domains.create(
    "capp_011CZkZjLP1cWxj5EtMmdgbq",
    match={
        "hosts": ["orders.example.com"],
        "methods": ["GET", "HEAD", "OPTIONS", "POST"],
    },
    action={"type": "allow"},
)
```

The Claude Tag API is a beta for Claude Enterprise organizations only.